**`currency` and the amount format in Get Skill Usage**

`currency` names the currency of a row's two monetary fields, `estimated_overage_spend` and `attributed_list_price`, in the Claude API's Get Skill Usage response (`GET /v1/organizations/analytics/skills`, Claude Enterprise plan, `read:analytics` scope). It is an uppercase ISO-4217 code: always "USD" when either amount is populated, and null when both amounts are null. The amounts themselves are decimal strings in the currency's minor unit, which is cents for USD, so "1250" is $12.50. `estimated_overage_spend` can contain fractional cents.

```json
{ "currency": "USD", "estimated_overage_spend": "1250" }
```